**The `tool_use` block for a programmatic tool call**

A `tool_use` block represents one tool call in a Claude API response. In the Claude Cookbook's Python tutorial on programmatic tool calling (PTC), where Claude's code calls tools from the code execution environment, every call made by that code arrived as a block of its own. The run, dated November 24, 2025, used `claude-sonnet-4-6`. Each block had a unique ID beginning with `toolu_`, a caller, and a JSON input. The `get_expenses` call with ID `toolu_01Nq2au3W69RmDFZaSdqe6u1` had the code execution environment as its caller and this input:

```json
{"employee_id": "ENG007", "quarter": "Q3"}
```